**quickdesign init: there from day one?**

No. According to the README roadmap of `@quickdesign/cli`, the QuickDesign command-line tool, `init` arrived in v0.3, a release marked complete. It is a one-time bootstrap that combines three steps: a doctor check, installation of the bundled Claude Code skill, and login.

```bash
npm install -g @quickdesign/cli
quickdesign init        # one-time bootstrap: doctor + skill + login
```

The roadmap credits v0.3 with three further additions. `video subtitle` brought auto-subtitle and karaoke captions. Refresh-token handling joined the authentication code. Browser OAuth received a Chrome PNA fix, along with a parallel terminal-paste fallback. `init` does not run automatically after `npm install`; you run it deliberately the first time you use the CLI on a machine.